`anthropic-version` and `anthropic-beta` are the optional headers of the beta Update a Memory Store endpoint for Claude Managed Agents on Amazon Bedrock (`POST /anthropic/v1/memory_stores/{memory_store_id}`). The first is a string, and the second is an array of AnthropicBeta values. An example request that updates a memory store, a named container for agent memories, sends them like this:

```
anthropic-version: 2026-10-21
anthropic-beta: managed-agents-2026-04-01
```